# Flashcards: Claude Files API Fit, Platforms and Models

**Card 1. What problem does the Files API solve?**
It removes repeated uploads. When many Claude API requests need the same content, the content is stored once and each request cites its `file_id`, the unique identifier returned at upload. The pattern is called create once, use many times.

**Card 2. Who can use a stored file, and for how long?**
The file is accessible to the entire workspace. It is kept until it is explicitly deleted or reaches its configured expiration.

**Card 3. Is the Files API eligible for zero data retention (ZDR)?**
It is not, because files persist until deletion or expiration.

**Card 4. Name the platforms and the release status on each.**
There are four, and the feature is stable on all of them: the Claude API, Claude Platform on AWS, Claude Models on Google Cloud (Anthropic managed) and Microsoft Foundry (hosted on Anthropic).

**Card 5. A Managed Agents session needs an uploaded file. What are the options?**
Either mount the file in the session's sandbox, or refer to its `file_id` in a `user.message` event.

**Card 6. Which Fable models are supported?**
The three are `claude-fable-5-2`, `claude-fable-5-1` and `claude-fable-5`.

**Card 7. Which Mythos models are supported?**
The four are `claude-mythos-5-2`, `claude-mythos-5-1`, `claude-mythos-5` and `claude-mythos-preview`.

**Card 8. Does a supported model accept every stored file?**
Not necessarily. In a Messages request, a `file_id` works only on models that support that file's type.